**MCP log redaction and gateway certificate checks in Claude Code 2.1.257**

MCP connection and OAuth debug/error logs were improved in Claude Code 2.1.257 so that credentials carried in a server's URL or request headers are redacted. Claude apps gateway requests changed in the same release: sign-in and token refresh requests now verify the gateway's pinned TLS certificate. The managed settings fetch already performed that verification.